**`session_thread_id` identifies the caller**

`session_thread_id`, found on a tool-use event in Claude Managed Agents (beta), names the thread of a dynamic workflow run that made the call. It is useful for logging or for showing which part of the run is waiting. The reply doesn't need it: answer with the `tool_use_id` alone, or with the `custom_tool_use_id` alone.